A developer of a real estate listing tool holds an AWS-signed token in a shell variable named `JWT` and wants to trade it for Claude API access with plain curl, to see the raw response.

Workload Identity Federation exposes this exchange at `https://api.anthropic.com/v1/oauth/token`, which takes a JSON body:

```bash
curl -sS https://api.anthropic.com/v1/oauth/token \
  -H "content-type: application/json" \
  -d @- <<JSON
{
  "grant_type": "urn:ietf:params:oauth:grant-type:jwt-bearer",
  "assertion": "$JWT",
  "federation_rule_id": "fdrl_...",
  "organization_id": "00000000-0000-0000-0000-000000000000",
  "service_account_id": "svac_...",
  "workspace_id": "wrkspc_..."
}
JSON
```

The JWT, here obtained from STS `GetWebIdentityToken`, goes in `assertion`, and `grant_type` is the JWT bearer URN shown. The developer replaces the placeholders with real values. The federation rule ID begins with `fdrl_`, the organization ID is a UUID, the Anthropic service account ID begins with `svac_`, and the workspace ID begins with `wrkspc_`.